**Q: No sessions are running, yet our self-hosted Claude Managed Agents server keeps contacting the Claude API. Is it running the model in the background, and can I slow it down?**

What you're seeing is most likely the credential check, which runs no inference. When the Claude API is the inference provider (the service that answers model calls), the server asks the Claude API whether its credential for model calls is valid. By default it does so at startup and every 60 seconds after that.

To change the frequency, set `health.check_interval`. These checks also carry none of the `anthropic-managed-agents-*` session, agent, and environment ID headers that can accompany model calls, which helps when telling the two kinds of request apart.